Last week's change to a chess-coaching app looked harmless. The developer removed the fixed reasoning allowance from requests to Claude Opus 4.6 and let Claude decide when to think. Coaches preferred the earlier explanations, so she wants the old setup back.

She had migrated from extended thinking, which uses a fixed `budget_tokens` budget, to adaptive thinking. On Claude Opus 4.6 and Claude Sonnet 4.6 that move can be undone: restore the budget and set `thinking.type` to `"enabled"`. Make the switch between turns, not partway through one. In the Python SDK:

```python
client = anthropic.Anthropic()

response = client.messages.create(
    model="claude-opus-4-6",
    max_tokens=16000,
    thinking={"type": "enabled", "budget_tokens": 10000},
    messages=[{"role": "user", "content": "Why was 12...Nf6 a mistake in this game?"}],
)
```

The first request after the rollback misses the prompt cache. Extended thinking also remains deprecated on both models, even though the requests work.